**Q: Our build machines have no GitHub SSH key, so how can Claude Code fetch plugins there? We also use workload identity federation with a rule spanning several workspaces. Can we target just one?**

A: Claude Code 2.1.141 added an environment variable for each case. `CLAUDE_CODE_PLUGIN_PREFER_HTTPS` makes Claude Code clone GitHub plugin sources over HTTPS instead of SSH, and it is meant for environments without a GitHub SSH key.

`ANTHROPIC_WORKSPACE_ID` is for workload identity federation. When the federation rule covers more than one workspace, this variable scopes the minted token to a specific workspace.